The `com.anthropic:anthropic-java` artifact, Anthropic's Java SDK, first uses Claude API version `2026-10-21` at version 3.0.0. Version 3.0.0 of six other artifacts goes with it: `anthropic-java-bedrock`, `anthropic-java-vertex`, `anthropic-java-aws`, `anthropic-java-foundry`, `anthropic-java-google-cloud`, and `anthropic-java-mcp`. A project that depends on any of these should move it to 3.0.0 in the same upgrade. Calls to models numbered 4.6 or lower on Amazon Bedrock should keep their current SDK version.